**Q: Is there a separate Terraform provider to install for each cloud that hosts Claude? I searched for an AWS one and a Google one and came up empty.**

You keep using the single `anthropic` provider and tell it which cloud to target with the `platform` argument in the `provider "anthropic"` block. It takes three values:

- `"aws"` for Claude Platform on AWS
- `"google_cloud"` for Claude Models on Google Cloud (Anthropic managed)
- `"bedrock"` for Claude Managed Agents on Amazon Bedrock

Each value comes with its own required arguments. Google Cloud, for example, needs a project and a workspace:

```hcl
provider "anthropic" {
  platform             = "google_cloud"
  google_cloud_project = "my-project-id"
  workspace_id         = "wrkspc_01AbCdEf23GhIj"
}
```

The complete argument list is on the provider's Terraform Registry page, `registry.terraform.io/providers/anthropics/anthropic`.